Claude Models on Google Cloud, in both its Anthropic managed and Google managed forms, and Microsoft Foundry (hosted on Anthropic) match the Claude API in their support for per-message effort. This beta Messages API feature changes effort mid-conversation through a `system` message with `output_config.effort`. All of these platforms list the same ten models: Claude Fable 5.2, Claude Mythos 5.2, Claude Fable 5.1, Claude Mythos 5.1, Claude Opus 5.6, Claude Opus 5.5, Claude Opus 5, Claude Sonnet 5.6, Claude Sonnet 5.5 and Claude Haiku 5.5.